An economics lecturer has cloned Anthropic's claude-quickstarts repository and would like to be guided through setup step by step. She has one free evening to get the money-advice chat running. For the CopilotKit finance assistant quickstart, in `managed-agents/copilot-kit-ag-ui`, the README's fastest route is a single command, run from that directory:

```sh
claude "walk me through setting up this demo"
```

The command starts Claude Code, which reads the project's `CLAUDE.md` file and walks her through three things: the prerequisites, the provisioning, and the first conversation with the assistant. The directory matters because the guidance comes from this project's own `CLAUDE.md`. People who prefer manual setup can follow the README's prerequisites and commands instead.